**Q: What comes back from `completion/complete`? Just a list of strings?**

The list is wrapped in an object. In the Model Context Protocol (MCP) 2026-07-28 specification, the result, called CompleteResult, holds a `completion` object with up to three fields. `values` is the array of suggestions. `total` gives the total number of matches and is optional. `hasMore`, also optional, is a boolean that shows whether additional results exist.

```json
"result": {
  "resultType": "complete",
  "completion": {
    "values": ["python", "pytorch", "pyside"],
    "total": 10,
    "hasMore": true
  }
}
```

Here the server returned three suggestions out of ten matches. Write your client so that it copes when `total` or `hasMore` is absent.